**Organization settings > Cloud environments**

Organization settings > Cloud environments, at claude.ai/admin-settings/cloud-environments, is where you revoke an Agent Proxy key for Claude Code's self-hosted Agent Proxy. In a planned replacement on a VM, the new key is already in place when you revoke the old one there. The proxy then normally switches to the new key without a restart. While that switch is happening, the proxy's `/readyz` readiness endpoint can briefly answer 503.